# Code review: weekly connector totals from Get Connector Usage

The Python change below aggregates daily rows for one connector. The rows come from `GET /v1/organizations/analytics/connectors`, the beta Claude API analytics endpoint for Claude Enterprise organizations (`read:analytics` scope required), already parsed from JSON.

```python
def weekly_totals(daily_rows):
    users = sum(r["distinct_user_count"] for r in daily_rows)
    reads = sum(r["read_call_count"] or 0 for r in daily_rows)
    writes = sum(r["write_call_count"] or 0 for r in daily_rows)
    return {"users": users, "calls": reads + writes}
```

**Comment 1: users are double-counted.** `distinct_user_count` is the number of distinct people who used the connector that day. A person active on five days adds five to this sum. In date-range mode the API recomputes the field as an exact distinct count over the window and never sums daily values.

**Comment 2: a bucket is missing.** Each tool call recorded on a classified surface falls into exactly one of three fields. `read_call_count` holds calls that a trusted read-only annotation marked read-only, `write_call_count` holds calls that it marked not read-only, and `unclassified_call_count` holds calls with no trusted annotation. All three count calls, not users, and only their sum equals the classified calls.

**Comment 3: `or 0` hides unknowns.** These fields are null, never 0, when the read/write split is not enabled for the organization or the day predates 2026-05-29. Summing daily values is right for calls, but a window reaching back before 2026-05-29 must total to null, not to the sum of its covered days.

**Requested change.** Use rollup mode, which applies both call-count rules on the server and returns the exact user count:

```bash
curl "https://api.anthropic.com/v1/organizations/analytics/connectors?starting_date=2026-09-07&ending_date=2026-09-14" \
    -H "Authorization: Bearer $ANTHROPIC_API_KEY"
```